**Scope within the telemetry destination and analytics actions (Claude Platform on AWS)**

An IAM action in the `aws-external-anthropic` namespace is *account-scoped* when a workspace ARN in the statement's `Resource` has no effect on it. Such an action has to be granted with `Resource: "*"`. On Claude Platform on AWS, the telemetry destination family contains both account-scoped actions and actions tied to one workspace.

A telemetry destination exports telemetry from workspaces, and nine actions govern it. Seven have `Account` in their names, and all seven are account-scoped:

- `CreateAccountTelemetryDestination`
- `GetAccountTelemetryDestination`
- `ListAccountTelemetryDestinations`
- `UpdateAccountTelemetryDestination`
- `DeleteAccountTelemetryDestination`
- `TestAccountTelemetryDestination`
- `ListAccountTelemetryDestinationWorkspaces`

The last one deserves attention. It authorizes `GET /v1/organizations/telemetry_destinations/{id}/workspaces`, and although it lists workspaces, it still needs `Resource: "*"`.

`AddTelemetryDestinationWorkspace` and `RemoveTelemetryDestinationWorkspace` are the two remaining actions. They authorize `POST` and `DELETE` on `/v1/organizations/telemetry_destinations/{id}/workspaces/{workspace_id}` and apply to the workspace named in that route. Both work only when the destination's **Workspaces** option is **Selected**. A destination with an **All except** list is edited through `UpdateAccountTelemetryDestination` instead, which makes that edit an account-scoped operation.

The Usage and Cost Analytics API has no workspace-level counterpart. `ListAccountUsage` authorizes `GET /v1/organizations/analytics/usage`, and `ListAccountCost` authorizes `GET /v1/organizations/analytics/cost`. Both are account-scoped, so a policy cannot narrow them to one workspace by naming its ARN. CloudTrail classifies these two actions as Data events, its category for high-volume, data-plane operations.